**The ≥80 confidence threshold in the Feature Development Plugin**

A confidence of 80 or higher is the bar an issue must reach to be reported, according to the README of Anthropic's Feature Development Plugin. The README calls this confidence-based filtering and says only high-confidence issues are reported. The filter is one focus area of a review that detects bugs, flags code quality problems, and checks compliance with the project guidelines in CLAUDE.md. The agent that applies it is `code-reviewer`.